How often the change recurs helps decide the tool. An admin who has a single adjustment to make to the GitHub repositories Claude uses from Slack should edit the Claude Tag Bundle in claude.ai. A pipeline that grants and revokes a team's repositories, a repository list kept under version control, or a repository that Claude should read but not write to are cases for the Bundle repositories endpoints of the Claude Tag API. That API is a beta available only to Claude Enterprise organizations.